A ceramicist named Anjali has avoided every AI workshop in her town because each one opens by assuming she will adopt the tools. She is open to the question but refuses to have it answered for her in the first five minutes.

"AI Fluency for creative work", a Claude Academy course, takes the opposite opening position. It deliberately starts from no AI use. From there it hands the learner two analytical tools. The Creative Value Lens looks at the kinds of value that creative work produces, and the Production Lens looks at what the work costs to make and how technology acts on those costs. Anjali would apply both to her own practice to decide whether AI belongs in it at all, and if so where and how.